Fast mode is the Claude Platform option for cases in which output speed outweighs cost. With it, a model generates as much as 2.5 times more output tokens per second. Two conditions apply. The feature works on supported models only, and it is billed at premium pricing. The 2.5 figure is an upper limit ("up to"), so it should not be read as a fixed speedup for every request.